A partner may already have a name for its agent and want to keep it while crediting Claude. When the agent runs on Claude Managed Agents, which is in beta, Anthropic's branding guidelines provide a form for this case. The partner's own name comes first and the attribution follows, giving the pattern "{YourAgentName} Powered by Claude".